**Field guide: what goes into a Claude Sonnet 5.5 request, and what stays out**

Consider an app that reads photos of grocery shelves and writes a restocking list. Claude Sonnet 5.5 suits that input, because it accepts both text and images. Its output is text only. Three parts of the request need attention.

*The model ID depends on the platform.*

| Where the request goes | ID to send |
| :-- | :-- |
| Claude API, Microsoft Foundry, Claude Platform on AWS, or either Google Cloud offering | `claude-sonnet-5-5` |
| Amazon Bedrock | `anthropic.claude-sonnet-5-5` |
| Amazon Bedrock (bedrock-runtime) | `global.anthropic.claude-sonnet-5-5` |

Claude Platform on AWS is the easy one to get wrong, since it has AWS in its name yet takes no prefix.

*The thinking setting is optional.* Without it, Claude Sonnet 5.5 uses adaptive thinking, in which the model decides how much to think. To turn off up-front thinking, the app sends the lowest setting:

```
thinking: {type: "between_tools"}
```

That setting has a condition: effort, the control for thinking depth, latency, and cost, has to be `high` or below. The `"disabled"` type is not an alternative on this model, and sending it returns a 400 error.

*Three parameters must be absent.* A developer who wants to tune the wording of the lists may reach for `temperature`, `top_p`, or `top_k`. Claude Sonnet 5.5 returns a 400 error when any one of them is set.

If the app needs to know the model's limits and capabilities at runtime, it can query them through the Models API instead of hard-coding them.